One question holds up a pull request for a garden-layout agent. The company's Claude requests already run under zero data retention, and the reviewer wonders whether having Claude Sonnet 5 ask a stronger model for planning advice changes that.

The feature involved is the advisor tool (beta), where the working model, the executor, consults an advisor model during generation. It is eligible for zero data retention: the advisor's output comes back in the API response, and nothing is stored server-side afterward. The restriction concerns Covered Models. Claude Opus 5.6 is one, and it requires 30-day data retention, whether executing or advising, unless the organization qualifies to use Covered Models with zero data retention. A request fails if the organization or workspace doesn't meet that. The reviewer should therefore check which advisor is named; `claude-opus-5-5` isn't a Covered Model and can advise Claude Sonnet 5.